**Q: Huge sessions list in the Claude Code VS Code sidebar. Any way to show just the ones waiting on me?**

Yes, as long as you're on Claude Code v2.1.271 or later. The filters sit at the top of the sessions list in the Activity Bar. Click the funnel icon to open **Filter by status**, then check the states you want displayed. The choices include **Needs input**, **Working**, and **Completed**, and **Needs input** is the one that matches your request.

One side effect to remember: archived sessions are hidden whenever a filter is on. Turn your filters off before you go looking under **Archived sessions**.